**Seeing Excel versus Word connector use in Claude Enterprise analytics**

*I grouped Get Connector Usage by product and expected separate rows for Excel, Outlook, PowerPoint and Word. All I got was something called `office_agent`. Where did the detail go?*

It sits inside that row. When `GET /v1/organizations/analytics/connectors` (beta) is grouped with `group_by[]=product`, Office Agent activity is labeled `office_agent`, and its per-surface breakdown is in the row's `office_metrics` object, which has `excel`, `outlook`, `powerpoint` and `word` entries:

```json
"office_metrics": {
  "excel": { "distinct_session_connector_used_count": 0 },
  "outlook": { "distinct_session_connector_used_count": 0 },
  "powerpoint": { "distinct_session_connector_used_count": 0 },
  "word": { "distinct_session_connector_used_count": 0 }
}
```

Calling the endpoint takes a Claude Enterprise plan and an API key with the `read:analytics` scope.